**The `POST /mcp` route in the `build-mcp-app` scaffold**

`POST /mcp` is the Express route through which the `build-mcp-app` scaffold (`mcp-server-dev` plugin) serves MCP. Each request gets a new `StreamableHTTPServerTransport`, which is closed on the response's `close` event. The server connects to that transport, the transport handles the request, and the app listens on `process.env.PORT ?? 3000`. For local-only widget apps, such as ones driving a desktop app or reading local files, the skill says to swap in `StdioServerTransport` and package via the `build-mcpb` skill.

```typescript
app.post("/mcp", async (req, res) => {
  const transport = new StreamableHTTPServerTransport({ sessionIdGenerator: undefined });
  res.on("close", () => transport.close());
  await server.connect(transport);
  await transport.handleRequest(req, res, req.body);
});
app.listen(process.env.PORT ?? 3000);
```